Only one way of writing a repository entry works in both of a Claude Tag Bundle's lists, write access and read-only. Wildcard entries and entries that start with a GitHub Enterprise host go in the write access list alone. The shared form names a single github.com repository as a GitHub organization, a slash, and the repository, as in `acme/docs`. That form is `owner/repo`, used in the Claude Tag API, which is in beta and restricted to Claude Enterprise organizations.